**Receiving untranslated Zoom captions on Windows**

An app that wants closed captions with no translation applied can switch translation off through the same method that selects a target language. The Zoom plugin's Windows Meeting SDK captions guide, in the anthropics/knowledge-work-plugins repository, reserves one ID for this purpose and labels it "Disable translation". That ID is -1, passed to `SetTranslationLanguage()` on the `IClosedCaptionController` (stored below as `g_captionController`).

```cpp
// -1 = disable translation
err = g_captionController->SetTranslationLanguage(-1);
```